**Why a self-hosted session may be unable to attach a memory store**

A design for Claude Managed Agents that combines a self-hosted sandbox with memory stores won't work everywhere. On one platform, such sessions can't attach memory stores at all. That same platform also handles worker authentication differently: the worker, which is the developer-run component executing the agent's tools, uses IAM instead of an environment key. These two exceptions apply to `self_hosted` environments on Claude Platform on AWS.